# Worked example: preparing SSH hosts for a Claude Desktop update

An administrator runs three Linux hosts for Claude Desktop SSH remote sessions and reviews their hooks before devices update.

**Host A has a `WorktreeCreate` hook that shouldn't run.** From Claude Desktop 18.57950.1, a session started with **Worktree** turned on runs this hook by default. Adding `EnterWorktree` to `disabledBuiltinTools` in Claude Desktop's configuration would turn it off on all three hosts, and host B still needs its hook. She therefore sets `disableAllHooks` to `true` in host A's Claude Code managed settings, accepting that the host's other hooks stop too. Because new managed settings can replace Claude Desktop's policy, including the sandbox, she follows "Add a key to Claude Code managed settings".

**Host B creates session folders that aren't under Git.** From Claude Desktop 19.28495.1, a user who deletes such a session triggers the host's `WorktreeRemove` hook, which can delete the folder. Without Git, the hook is the only protection for unsaved work, so she changes it to stop with an error when it finds any.

**Host C's users depend on a sub-agent that approves tool calls.** The approving hook sits in the sub-agent's header, the `hooks` key of its frontmatter. In **Auto mode** with Claude Desktop 19.9903.1 or later, that approval doesn't count. She plans to move the hook to a settings file on the host and first checks what it approves. After the move it will run in every session that loads it, whether or not the sub-agent has started.